**Self-test: five eval situations, with answers**

Each situation concerns an eval of an application built on the Claude API. "Gold" means a case's reference answer.

**1. A routing eval has four equally plausible queues. A script that always picks the most frequent queue scores far above chance. What follows?**
The eval is partly measuring an annotation artifact, a surface pattern that predicts the label, and not only the task. A majority-class or no-op baseline is the control for this.

**2. An author makes a case "harder" by rewriting it in convoluted language. Is that an improvement?**
No, it is a defect. The score now measures skill at deciphering the prompt. The problem should be stated plainly and be hard in itself.

**3. A team migrating from model A to model B saves A's production outputs as gold. Is the comparison fair?**
It is not. The incumbent looks best by construction, and the successor is penalised for every stylistic difference. A's outputs must never be the gold when the question is A vs B.

**4. An eval's references are known to be model-generated. What are the remedies?**
There are two: replace reference-similarity scoring with a rubric or a pairwise judge, or have a human verify a sample of the references first.

**5. A per-case LLM auditor (one model call that inspects one case) finds nothing ambiguous in a case. Does it owe a reason?**
No. It answers yes/no on `ambiguous`, `gold_suspect`, `answerable_from_memory`, `grader_too_strict`, `grader_too_lenient`, `trivially_cheatable` and `other`, and writes a one-line reason only for a yes.